**What `user_usage_report` counts and what it omits**

`GET /v1/organizations/analytics/user_usage_report`, a legacy Claude API report for Claude Enterprise organizations, covers only usage that is attributed to a user account. Usage without an account behind it is absent, which includes Code Review usage and Claude Tag (Claude in Slack) usage in Slack channels. One-to-one direct messages with Claude Tag do show up, under product `claude-tag`, but only for members who have connected a Claude account. A complete view by product comes from a different call:

```
GET /v1/organizations/analytics/usage_report?group_by[]=product
```